Mei supports a consultancy with Windows, macOS and Linux machines. She wants to decide whether connecting Microsoft 365 in Claude Desktop on 3P (third-party deployment) goes through the operating system's own sign-in or opens a browser.

The managed-configuration key `microsoftAuthBroker`, an enum available since version 1.19367.0, makes that choice:

- `auto` (default) uses the OS identity broker, and otherwise the browser.
- `disabled` uses the browser only.
- `required` fails without the broker.

The OS identity broker is Web Account Manager on Windows and the Company Portal SSO extension on macOS. Linux has no broker, so `required` is not supported there. For her mixed fleet, `auto` covers all three systems, with Linux users signing in through the browser. Should she choose `required` for the Windows and macOS devices, she must update them all first, because an older app version treats `required` as `disabled`.